**Keeping a tool out of the prompt until it's found**

*We have a big pile of custom tools in our Claude integration, and I'd rather not have every one of them in the prompt from the start. Is there a setting that holds some back?*

Set `defer_loading: true` on those tool definitions. In the Claude beta Messages API, a custom tool with this optional boolean set to true is not included in the initial system prompt. It is loaded only when tool search returns it via a `tool_reference`.

```json
{
  "name": "export_report",
  "input_schema": {"type": "object"},
  "defer_loading": true
}
```

Plan around that dependency, because a deferred tool relies on tool search returning it in order to be loaded.